For a drug or biologic trial, Claude first identifies the product by chemical, generic and trade name, class, molecular structure and formulation. It then explains the biological target, the type of interaction (agonist, antagonist or inhibitor), downstream effects and why the mechanism matters to the disease's pathophysiology. Pharmacology, nonclinical studies and prior clinical experience complete the five parts. Together they form the Drug Background in the clinical-trial-protocol skill of the anthropics/healthcare GitHub repository.